If external browsing still works in the Claude Code desktop app after an administrator tried to block it, and a warning was logged, the managed value may have the wrong type. A quoted `"true"` or a `1` is not a Boolean, so the app ignores it and warns. A value of `false` is valid but keeps external browsing available. The form that works is the unquoted JSON Boolean on the `disableBrowserExternalNavigation` key in `managed-settings.json`:

```json
{
  "disableBrowserExternalNavigation": true
}
```